**Custom tier** is the text of the badge on the **Rate limits** page of the Claude Console for Claude Platform on AWS. Every organization on this platform gets the same badge, regardless of its real usage tier (the step that pairs rate limits with a monthly spend cap). A new organization on the Start tier sees **Custom tier**, and so does one on a higher tier.